# Briefing: the high-risk flag scan in termination-review

The termination-review skill, part of the employment-legal plugin in anthropics/claude-for-legal, calls Step 2 of its workflow "the most important step." In it, Claude is told to check every flag listed in the plugin's CLAUDE.md configuration. The default set has eight flags, each tied by the skill to a type of risk.

| Flag | Risk the skill names | What sets it off |
|---|---|---|
| Recent complaint | Retaliation claim | A recent complaint to HR, an ethics hotline or a regulator |
| Protected leave | Leave-law interference or retaliation | On, or recently back from, FMLA or state-equivalent, disability, parental or military leave |
| Protected class + timing | Discrimination claim | Protected class recently disclosed or visible, such as a pregnancy announcement, religious accommodation request or disability disclosure |
| Whistleblower | Federal and state whistleblower statutes | Concerns raised about illegality, safety or fraud |
| Thin documentation | "Why now?" problem | A performance termination with no PIP (performance improvement plan), written warnings or documented feedback |
| Comparator problem | Disparate treatment | Someone else does the same thing and is not being terminated |
| Contract/handbook promise | Breach | An offer letter, handbook or other writing promises a process that is not being followed |
| Exempt misclassification | FLSA and state wage claim with liquidated damages | A combination of state, classification and title |

A single flag is enough to change the course of the review. When any one fires, the skill has Claude escalate according to the table in the configuration, and the termination does not go forward without sign-off. The skill stresses the order of events in its own words: "Not after. Before."